The Profound plugin in the Claude marketplace brings a user's Profound data (visibility, citations and AI bot traffic) into Claude. Beyond access to that data, its listing describes what a user can build with it: "automated reports, alerts, and other workflows to power your marketing data." Reports and alerts are the two kinds of workflow that the listing names specifically.